Marcus, a project coordinator at a construction company, asks in a test question when a finished site inspection took place. He realizes a language model could write the correct date several ways and still be marked wrong.

Under Anthropic's MCP Server Evaluation Guide (mcp-builder skill), which covers testing MCP servers that give LLMs tools, answers are verified by direct string comparison. If an answer can be written in many formats, the question must specify the format, as in "Use YYYY/MM/DD.", "Respond True or False." or "Answer A, B, C, or D and nothing else." Each answer should be a single value, such as a user or channel ID or name, URL, title, numerical quantity, timestamp, boolean, email address, file name or multiple-choice answer. It must not require special formatting or complex, structured output. Marcus adds "Use YYYY/MM/DD." to his question.